# Policy template: sensitivity labels in Inference hooks file checks

Fill in the bracketed choices. The template is for Claude Enterprise organizations whose AI security server judges uploads through Inference hooks file checks (beta). "Answer" means the value of `file.sensitivity_labels.type` in a file frame, the request Anthropic sends for a covered upload.

**1. Purpose.** The rule catches mistaken uploads of files with Microsoft Purview labels. It is not a barrier to a member who means to evade it, since labels are text in the file and any editor can change or strip them.

**2. Blocked labels.** The server keeps the GUID of each blocked label. Every sublabel gets its own entry, because a file names the applied label only and not its parent.

**3. Answer `found`.** The frame supplies up to 16 entries in `labels`. If any `label_id` matches clause 2, deny. A missing match settles nothing, because the list may leave labels out. If `labels` is empty, apply clause 7.

**4. Answer `not_applicable`.** Labels carry no information here. Decide from [chosen frame fields] and, if the organization sends file content, from that content.

**5. Answer `unreadable`.** The verdict is [allow or deny]. This choice may not be left blank.

**6. Answer `not_checked`.** The verdict is [allow or deny], and this choice is also required. A value that the server doesn't recognize is handled under this clause.

**7. Unlabeled files.** [State the criteria.] Finding no label is never, taken alone, a reason to allow a file.

**8. Testing.** Before the organization depends on the rule, [team] runs it against files that the organization itself labeled.